During code review, a senior engineer notices that a teammate starts authentication on one line and attaches the handler for its result on the next. The teammate argues that the two lines are adjacent, so their order cannot matter.

For the Zoom Meeting SDK on Windows it does matter, according to the Zoom plugin's troubleshooting guide. The event listener, which receives the SDK's callbacks, has to be set with `authService->SetEvent(authListener)` first, and `authService->SDKAuth(authContext)` comes second. Calling `SetEvent()` after `SDKAuth()` is too late for the callbacks to work. The guide shows both versions:

```cpp
// CORRECT: Set listener before SDK actions
AuthServiceEventListener* authListener = new AuthServiceEventListener(&OnAuthComplete);
authService->SetEvent(authListener);
authService->SDKAuth(authContext);  // Now callbacks will work

// WRONG: Set listener after
authService->SDKAuth(authContext);
authService->SetEvent(authListener);  // Too late!
```

The reviewer asks for the two calls to be swapped so that the listener is in place before authentication begins.